A chief financial officer at a food distributor is deciding which of his departments should try a new AI connection to business data. His shortlist includes marketing, logistics and the group that approves customer accounts. The Claude marketplace listing for D&B Finance Analytics names its intended users: finance and credit teams.

According to the listing, D&B Finance Analytics lets those teams verify businesses, evaluate financial and predictive risk, accelerate credit decisions, monitor portfolio health and take action. It says they can do this through AI assistants, agents and enterprise applications. For the CFO, that points to the people who check new business customers and watch existing accounts as the group to start with. They would also need a D&B Finance Analytics license, which the listing states is required.